A consultant has been asked by a mid-sized fund house where AI could fit into the way it invests. She wants a real example broken into a few clear categories for her slides.

T. Rowe Price, a global investment management firm, offers one. When the firm and Anthropic announced the expansion of Claude on September 10, 2026, they described three areas of the investment process where the firm uses it: research, multi-step processes, and tool building. In research, investment professionals ask Claude Cowork to synthesize complex information. In multi-step processes, teams work with Claude Cowork on knowledge-intensive tasks where consistency and oversight matter. In tool building, developers work with Claude Code to build and improve tools for investment and operating teams. Two of the three areas thus rely on Claude Cowork, and the third relies on Claude Code.